Noor's manager at a market-research firm wants tokens, web searches and cost for each agent run on AWS. Noor had been planning to tally these in her own logs.

Get Session (Amazon Bedrock), a beta Claude API endpoint, reports them when it retrieves a Managed Agents session by `GET /anthropic/v1/sessions/{session_id}`. The sample response has a `usage` object and a separate `stats` object:

```json
"stats": {
  "active_seconds": 0,
  "duration_seconds": 0
},
"usage": {
  "active_seconds": 0,
  "cache_creation": {
    "ephemeral_1h_input_tokens": 0,
    "ephemeral_5m_input_tokens": 0
  },
  "cache_read_input_tokens": 0,
  "input_tokens": 0,
  "list_cost": {
    "amount": "2500",
    "currency": "USD"
  },
  "output_tokens": 0,
  "server_tool_use": {
    "web_fetch_requests": 0,
    "web_search_requests": 3
  }
}
```

Noor takes token counts, `list_cost` and the web request counts from `usage`. The `amount` in `list_cost` arrives as a string, while the token counts are numbers. In the sample, `active_seconds` appears in both objects, and `duration_seconds` appears only in `stats`.